**Choosing between prompt versions**

When you have several versions of a prompt for Claude, you can line up their scores and adopt the top performer, or keep revising to look for something better still. That decision rests on each version having its own objective measurement. Producing such a measurement per version is the strength of the prompt evaluation workflow taught in the Claude Academy course on Claude with Amazon Bedrock.